Suppose Claude keeps handling most requests in a Slack channel but refuses the ones that need a connector from your own claude.ai account, known as a personal connector. Its reply explains that your Claude organization has turned off a model it needs in order to use those connectors in Slack. That model is Claude Opus 5. Enterprise plan admins are able to disable a model for the entire organization, and Claude Tag (Claude in Slack) declines personal-connector tasks until Claude Opus 5 is back on.